# Review of a Claude Code migration plan

A platform team manages Claude Code in the terminal from the Enterprise Admin Console and is moving developers to a new organization. The computers also run Claude Desktop on the company's provider. The draft plan reads:

```
1. Create the new connection with a Helper script.
2. Set allowedAdminConsoleOrgUUIDs on each computer.
3. Developers get the new hooks and helper in their open sessions.
```

**Comment on step 1.** Add an installation step. Claude Code checks the **Helper script** from the **Connection** page before it runs it, and does the same for the **OTLP headers helper script** from the **Telemetry & updates** page. Both fields apply only on a computer that accepts the organization's commands, as do **AWS profile name**, **AWS config directory**, **GCP credentials file path**, and the JSON settings `hooks` and `statusLine`.

**Comment on step 2.** That key doesn't change which organization's commands a computer accepts. The earlier organization can stay accepted for up to 30 days. Name the new organization in `forceLoginOrgUUID` in the computer's managed settings instead. Because these computers also run Claude Desktop on the provider, put `"parentSettingsBehavior": "merge"` beside it. The alternative is to delete `~/.claude/state/hybrid-organization-lock.json` in each developer's user account.

**Comment on step 3.** Either fix applies the next time Claude Code starts, so the plan needs a restart. Hooks also need Claude Code 2.1.336 or later. A computer that was missed shows `runs commands only from the organization whose commands ran here first` in `/status`, and neither hooks nor the status line applies there.